# Worked example: one dropped stream, two calls

A client serves a Claude Managed Agents session (beta, header `managed-agents-2026-04-01`) with async tools, so the agent keeps working while its tool calls run. `E1` and `E2` are the IDs of two call events on the same thread. This is one possible order of events:

```text
agent.custom_tool_use      E1, export_report
session.status_idle        requires_action, event_ids: [E1]
session.status_running
(the client's stream drops)
agent.custom_tool_use      E2, resize_images
session.status_idle        requires_action, event_ids: [E1, E2]
(the client reconnects)
user.custom_tool_result    E1
```

**Starting `E1`.** The client starts the export when `agent.custom_tool_use` arrives and doesn't wait for an idle event or a webhook, since neither is sure to come. Two idle events list `E1`, and the export runs once.

**Finding `E2`.** The agent made this call during the outage. A client that skips earlier events on reconnect would miss the call's event, yet `E2` still needs an answer.

**Pairing the result.** The most recent call before the result is `E2`, but the result belongs to `E1`. Matching by ID gives the right pair. No second result event for `E1` will appear on this thread's stream.

**Attributing the result.** Suppose the export is still running and the client has sent nothing. Then this `user.custom_tool_result` isn't the client's: the server writes that event when it closes a call, and a script can send it too. Had it appeared after the client's own send, the call ID wouldn't show who wrote it.

**Collecting the agent's text.** The client shouldn't depend on `agent.message` to carry everything that the agent writes.